Old Opus code and old Sonnet code take different routes to Claude Opus 5.6. Messages API code on a Sonnet model that predates Claude Sonnet 5 makes the trip in two stages, beginning with the Claude Sonnet migration guide. Code on an Opus model that predates Claude Opus 4.1 needs no earlier stage: it uses the list of changes and the checklist given for Claude Opus 4.1.